**Empty response: leave it out of `messages`**

An empty response has no blocks in its `content`, and Claude can end its turn with one while an async tool call (a slow custom tool call answered as running) is still open on the Claude API. It should not be added to `messages`, so a loop that stores every response needs a check. The API does accept an empty response followed by the late result. The risk is that Claude might then call `wait` and not report the result.